**Q: I pushed `allowNestedModelAccessUnderForceLogin` through server-managed settings and nothing changed. Where is it supposed to go?**

Claude Code ignores this key in server-managed settings, and also in the HKCU registry. It is a managed-only key, and it has three valid locations. Set it in the MDM policy if the machine has one, and otherwise in a managed settings file. If a `policyHelper` supplies the machine's settings, set it in the helper's output.

The key requires Claude Code v2.1.327 or later and lets `claude -p` commands in a self-hosted runner's sessions use `--nested-model-access` on a host with forced login. Deploy it to runner hosts only, because with it set to `true`, `forceLoginOrgUUID` and `forceLoginMethod` aren't a security boundary.